**How a scripted Claude Desktop change reaches users and Owners**

For users, it makes no difference whether a Claude Desktop configuration change came from a pipeline or from the console: their apps receive it the same way. Owners are told by email if the change touches where apps connect or sign in, what is allowed to run on devices, or the configuration's `status`. To trace such a write to its origin, they can use the ID in the message (`apikey_…`), which names the Admin API key involved.